A callback that watches each response passing through the Anthropic client's custom HTTP client gets a different class after the move to `anthropic` Python SDK 1.x, yet it reads the same attributes as before. Its argument now comes from `httpx2`, the API-compatible fork that replaced `httpx`. References to `httpx.Response` or `httpx.Request` in its signature or in an `isinstance` test become `httpx2.Response` or `httpx2.Request`, and that is the whole edit. These callbacks are the event hooks registered on the object given as `http_client`.

```python
import httpx2

def on_response(response: httpx2.Response) -> None:
    assert isinstance(response, httpx2.Response)
```